**payroll-prep: empty versus self-contradicting payroll data**

The payroll-prep skill in Anthropic's small-business plugin separates two look-alike failures. An empty payroll source is a data gap. A self-contradicting one is a tool defect, as when `qbo_payroll_get_company_payroll_readiness` answers `has_employees: false` and `run_payroll_ready: false` while `qbo_payroll_get_employees` returns employees for the same company. In that case the skill takes the roster from the employee list, stages no run while readiness says not ready, tells the owner both numbers, and produces a validated run sheet that the owner keys into QuickBooks Payroll.